**Our team uses the Anthropic-managed Claude offering on Google Cloud. What's the URL and auth for retrieving a single workspace there?**

On Google Cloud (Anthropic managed), the Get Workspace path `/v1/organizations/workspaces/$WORKSPACE_ID` is appended to a project-scoped URL on `claude.googleapis.com`. Authentication uses a bearer token printed by `gcloud auth application-default print-access-token`:

```bash
curl https://claude.googleapis.com/v1/projects/$ANTHROPIC_GOOGLE_CLOUD_PROJECT/locations/global/claudeOrganization/invoke/v1/organizations/workspaces/$WORKSPACE_ID \
    -H 'anthropic-version: 2026-10-21' \
    -H "Authorization: Bearer $(gcloud auth application-default print-access-token)"
```

Set `ANTHROPIC_GOOGLE_CLOUD_PROJECT` to your project and `WORKSPACE_ID` to the ID of the Workspace you want. The URL uses the location `global` and the segment `claudeOrganization/invoke` before the endpoint path, and the request sends the `anthropic-version` header with the value `2026-10-21`.